**Q: Do I have to type out all the zeros for `/autocompact` in Claude Code? And can I go as low as 50K?**

You have three ways to write the size, and they work for both the `/autocompact` command and the `--autocompact` flag:

* A plain token count, such as `200000`
* A number with a `k` or `M` suffix, such as `500k` or `1M`
* A bare number between 100 and 1000, read as thousands, so `200` gives 200,000

```text
/autocompact 200
```

A 50K window is out of range, because both the command and the flag accept sizes of 100K tokens or more. At the upper end, Claude Code caps the window at the model's context window.